`ANTHROPIC_AUTH_TOKEN`, `ANTHROPIC_PROFILE` and `fdrl_` are the search terms for Claude API access tokens when you migrate a `limited` cloud sandbox in Claude Managed Agents (beta). A second pair, `ANTHROPIC_ENVIRONMENT_KEY` and `ANTHROPIC_WORK_SECRET`, finds self-hosted worker credentials. These five strings matter because the Claude API's restrictions on `limited` sandboxes reach beyond API keys: access tokens and other Claude credentials can fail on the same restricted calls, so code that uses them is part of the migration.